Does a given Claude model, on a given platform, keep its thinking valid after on-demand compaction (beta `compact-2026-09-04`)? Reading `capabilities.compaction` from the Models API with the beta header will not tell, because that value describes only on-demand compaction itself. Assume the answer is no for any model missing from a platform's list; on Amazon Bedrock that includes Claude Mythos 5.1, Claude Mythos 5.2 and Claude Fable 5.2. The list is in the Availability section at `https://platform.claude.com/docs/en/build-with-claude/compaction-thinking-blocks`.